**How to prepare a pull request for the Anthropic SDK for Ruby**

Reviewers of anthropics/anthropic-sdk-ruby follow REVIEW.md, which lists findings to report as Important. An author can check a change against several of them before asking for review.

1. **List every public addition.** Each new public name, parameter or option should appear in the PR description, because an unlisted one is reported.

2. **Switch the feature off and compare.** A behavior change that still applies with the PR's feature switched off is an Important finding.

3. **Check the case of each word in new hand-written public names, parameters and options.** In PascalCase and camelCase, an initialism goes in capitals, as in `APIKey` and `UserID`, unless it starts a camelCase name. A product name that isn't an initialism keeps its capitals, as in `GitLab`. The finding does not apply when the name overrides or implements an existing one, or when it is the same option on another client.

4. **Cover each behavior change with a test.** The test has to fail before the change and pass after it. A behavior change without such a test is reported.

5. **Search for duplicates of the logic being fixed.** When logic exists more than once, a fix made to one copy is reported.

6. **Reread the comments.** REVIEW.md marks two kinds as Important: a comment that restates the code, and a comment that runs past three lines on a symbol that is not public.